**Q: New GitHub token in hand, and a Claude Managed Agents session that already has the repo mounted. What's the Java call to swap it in?**

Update the repository resource on the existing session. In the Anthropic Java SDK's beta API, first get the repository's resource ID by listing the session's resources, then call `update` with the new authorization token:

```java
var listed = client.beta().sessions().resources().list(session.id());
var repoResourceId = listed.data().get(0).asGitHubRepository().id();

client.beta().sessions().resources().update(repoResourceId, ResourceUpdateParams.builder()
    .sessionId(session.id())
    .authorizationToken("ghp_your_new_github_token")
    .build());
```

The lookup assumes that the repository is the first resource listed. This rotates the token carried by the mounted repository itself. The GitHub MCP credential is a separate item held in a vault.